An HR coordinator handles a routine that involves several steps in several apps each time someone changes teams. Looking up an answer does not finish it, because something has to be done in each place. She asks whether an AI tool can carry out the sequence rather than only explain it.

Glean Agents are what Glean offers for this. Glean is a context platform for enterprise AI listed in the Claude Marketplace, and its listing says Glean Agents pair Claude's reasoning with company context to complete multi-step tasks and take action across connected apps. The apps have to be connected to Glean for an agent to act in them. The listing says organizations can "build or use" Glean Agents, so her company could adopt an existing agent or create one for this routine.